Asking a user to approve timing rules is pointless if they can't then be applied, so for a question spanning a quarter or more and many reps, the actions are sized before any definition is proposed. Once agreed, the definition stays as pasteable text for reuse in a later session. Both practices come from the Common Room plugin's roi-attribution skill, which also has Claude begin each answer with `Definition: <name>` and any per-question overrides.